**Porting my homemade orchestration code to Claude Managed Agents**

*I built an agent on the Claude API and wrote the loop that drives it. Where do I deploy that loop when I move to Managed Agents?*

You don't deploy it anywhere. Claude Managed Agents is a hosted product, and Anthropic runs the agent loop. By default Anthropic also runs the sandbox and the infrastructure, so your job is to define the agent and the environment that it runs in, then start sessions, which are individual runs.

If you want to keep part of the execution on your side, the option is a `self_hosted` environment. It moves tool execution to your own worker. The loop stays with Anthropic in that setup too.